Claude's context window, the space that holds the material Claude works from in a conversation, handles substantial amounts of text. When a learning app built by Claude should cover your own textbook chapter, lecture notes or syllabus, paste the whole thing and skip the summary. Claude extracts structure and prioritizes content more effectively from complete material than from a condensed version.